# Self-test: complete the Claude API federation records for an Azure managed identity

Workload Identity Federation lets an Azure workload trade a Microsoft Entra token for an Anthropic access token. It relies on an issuer record, which identifies the tenant, and a federation rule, which decides whose tokens qualify. Assume v2.0 tokens. Answer these questions before reading on.

1. Which `jwks` setting suits an Entra tenant?
2. How many issuer records do three tenants need?
3. Does `audience` belong inside `claims`?
4. Which token expires after `token_lifetime_seconds`?

**Answers 1 and 2.** Discovery mode fits, because Entra publishes an OpenID Connect discovery document at the tenant's issuer URL. Three tenants need three records, each with these four fields:

```json
{
  "name": "azure-prod-tenant",
  "issuer_url": "https://login.microsoftonline.com/<TENANT_ID>/v2.0",
  "jwks": { "type": "discovery" },
  "max_jwt_lifetime_seconds": 86400
}
```

Managed identities require the `86400`, at the cost of a leaked Entra token staying exchangeable longer.

**Answer 3.** No. It is a direct child of `match`, while the identity's object ID (`oid`) and the tenant ID (`tid`) go in `match.claims`. Its value is the client ID GUID of the audience app registration, copied exactly from `aud` in a decoded token.

```json
{
  "name": "azure-inference-worker",
  "issuer_id": "fdis_...",
  "match": {
    "audience": "<APP_ID>",
    "claims": {
      "oid": "9f8e7d6c-1a2b-3c4d-5e6f-...",
      "tid": "<TENANT_ID>"
    }
  },
  "target": {
    "type": "service_account",
    "service_account_id": "svac_..."
  },
  "workspace_id": "wrkspc_...",
  "oauth_scope": "workspace:developer",
  "token_lifetime_seconds": 600
}
```

**Answer 4.** The 600 seconds apply to the Anthropic access token that the exchange returns, and the SDK refreshes that token. The Entra token is unaffected. The remaining fields tie the `fdis_...` issuer to the `svac_...` service account in the `wrkspc_...` workspace, with the scope `workspace:developer`.